No greeting, no preamble and no extra tags: the reply began at `<competitor>` and ended when the second such block closed. That was Claude's output in Anthropic's market-intelligence example, where two companies were analyzed. Tag names and their sequence matched the sample in the prompt. Every SWOT category (strengths, weaknesses, opportunities, threats) came back with three bullets, although the sample's placeholder read only "- Bullet points" and gave no count. The technique behind this result is constraining with examples, which means giving Claude an example of the output wanted.